# Questions and Answers: João Sobreira on Advolve and Claude

João Sobreira is a co-founder of Advolve, a company that automates digital advertising with Claude. The answers below summarize his statements in Anthropic's Advolve case study, which refers to Claude without a model version.

**Why is AI so central to Advolve's design?**
Sobreira called the company AI-native. For that reason, he said, Advolve built its entire system around having a trustworthy AI that could handle all the features the team had in mind.

**Why did Advolve pick Claude?**
The company evaluated multiple AI models first. Sobreira said it needed robust validation mechanisms, reliable code generation support and effective creative text for copywriting, and that Claude consistently outperformed the alternatives in Advolve's LLM evaluator testing.

**What performance did he claim for the platform?**
He framed it in terms of ROAS, or return on ad spend: "Our platform achieves human-level ROAS when managing multi-million dollar budgets in under 30 days."

**Which customers did he name?**
He named iFood and Cogna as examples, saying that Advolve is trusted by some of the largest companies in Brazil.

**Where did he want to take the company?**
"We aim to transform the adtech industry by building a deep tech company through AI," Sobreira said. He added that Advolve was focused on exploring fine-tuning to combine Anthropic's models with its proprietary solutions, and that it looked forward to hosting joint events with Anthropic in Brazil.